A session that you paused by itself in self-hosted Claude Managed Agents 0.14.0 isn't guaranteed to stay stopped once you move to a later release: it can run again. If it has to remain stopped, act while you are still on the old release and pause the session's agent. That pause is broader, since it halts every session belonging to the agent.